An agency with 1,000 active client workspaces on Claude Platform has reached the ceiling that applies by default, even though its true total may be higher. Any archived workspaces sit outside the tally, as does one workspace the agency never created. Going beyond 1,000 counted workspaces means asking the account team. The uncounted workspace that was there without being created, and that resists renaming, archiving and deletion in every organization, is the default workspace.